Self-verification of zero data retention (ZDR) access, by confirming retention settings and sending a test request, applies on three platforms: Claude Models on Google Cloud (Anthropic managed), Claude Platform on AWS, and the Claude API. Do it before moving your eligible customers' traffic. If you serve those customers through Claude Models on Google Cloud (Google managed), Microsoft Foundry, or Amazon Bedrock, the confirmation comes from your Anthropic account team.